A developer for a museum's ticketing kiosk halted the agent that edits exhibit descriptions. In the console, the agent carries a **Paused** label, but its sessions are marked **Idle**. She worries that the stop failed and that the sessions are simply waiting for more input.

That combination is possible on a self-hosted Claude Managed Agents server. The server's console can display an agent's sessions as **Idle** even while the agent itself is labeled **Pausing…** or **Paused**, so the session label doesn't tell her whether the pause worked.

The agent's own status does. With the Python SDK she retrieves the agent and waits for `status.type` to be `paused`:

```python
client = Anthropic()

agent = client.beta.agents.retrieve("agent_local_011CYm1BLqPXpQRk5khsSXrs")
print(agent.to_dict().get("status"))
```

That state usually arrives within 30 seconds.